The **status line** on each Claude for Government sign-in rule gives a tenant administrator diagnostics about that rule. **Last matched** tells when the rule most recently matched someone, or it reads **Never matched**. A **target deactivated** badge marks a rule pointing at an organization that has been deactivated. A **stale value** badge marks a rule whose condition refers to something that no longer exists, for example a domain removed from the verified list. Evaluation skips any rule that carries either badge.